**Comparing the Wealthbox connector's creating tools and retrieving tools**

The Wealthbox connector in the Claude marketplace links Claude to Wealthbox, a CRM (customer relationship management system) for financial advisors and wealth management firms. The tools on its listing fall into two groups by name: those beginning with Add or Create, and those beginning with Get. Each group shown has twelve tools.

Six record types appear in both groups:

| Record type | Creating tool | Retrieving tool |
|---|---|---|
| Contact | CreateContact | GetContact |
| Custom object | CreateCustomObject | GetCustomObject |
| Event | CreateEvent | GetEvent |
| Note | CreateNote | GetNote |
| Opportunity | CreateOpportunity | GetOpportunity |
| Project | CreateProject | GetProject |

The remaining six tools for creating and adding are AddRelatedContact, AddTag, CreateComment, CreateTag, CreateTask and CreateWorkflow. On the retrieving side, the other six are GetCustomFieldValue, GetCustomObjectType, GetMeeting, GetOpportunityPipeline, GetOpportunityStage and GetRepeatingTask.

Several of these names match abilities that the listing describes in prose. The connector works with the custom objects and custom fields specific to a firm, and the names CreateCustomObject, GetCustomObject, GetCustomObjectType and GetCustomFieldValue refer to those records. It adds comments and tags to keep records organized, which corresponds to CreateComment, CreateTag and AddTag. It links related contacts together, which corresponds to AddRelatedContact. The listing also says that the connector looks up users, teams and workspaces across the organization.